A security analyst named Hana sees an alert from the endpoint tool on a Linux development server: a process wrote to its own memory file just as a developer connected Claude to the machine.

This can be expected behavior in Claude Desktop's SSH remote sessions. With Claude Desktop 19.28495.1 or later and Claude Code 2.1.345 or later, on a Linux host or in WSL, Claude Code can write to its own `/proc/self/mem` as it starts. It does so to clear the inference credential from its environment. Some endpoint security tools report that write. Hana can check the versions and the process against this description. If her tool is set to refuse the write, the session still starts.